**Q: I'm about to paste some real replies I've written into my Claude prompt as examples. Anything I should clean up first?**

Read all the replies together and look for anything that repeats by accident. Take out whatever you don't want copied, because Claude can copy anything the examples have in common.

A coffee company might find a brewing tip in every one of its sample replies to reviews. Left in, that tip might turn up in a reply to a customer who didn't ask for one. Likewise, if your replies were written on a phone and each ends with "Sent from my phone," remove that line before you add them to your Claude Platform prompt.